# Decision guide: which Anthropic.Bedrock (C#) version introduced the model or feature you need?

When a C# project uses the Anthropic SDK's Anthropic.Bedrock package, the release that introduced a feature sets the lowest version worth considering. The cases below cover models, fallbacks and token features.

**You want claude-opus-4-7.** It was added in 0.5.0 on 2026-04-16. That release also added token budgets and `user_profiles`.

**You want claude-mythos-5 or claude-fable-5.** Both models gained support in 0.9.0 on 2026-06-09, together with support for server-side fallbacks on refusal, meaning fallbacks handled on the server when a request is refused.

**Your API provider does not support server-side fallbacks.** Version 0.9.0 covered this case as well. It added a client-side fallbacks middleware intended for API providers without server-side fallback support. The choice between the two mechanisms therefore turns on the provider:

- Server-side fallbacks on refusal are the option where the provider supports them.
- The client-side fallbacks middleware is the option where the provider does not.

**You want to count tokens with the Bedrock client.** Token counting on the Bedrock client arrived in 1.2.0 on 2026-12-16. Do not confuse it with token budgets, which were a separate feature from 0.5.0, eight months earlier. A project on 0.5.0 or 0.9.0 is past the token budgets release but still predates token counting on the Bedrock client.

**You need several of these together.** Take the highest version among them. An application that calls claude-opus-4-7 and claude-fable-5 starts from 0.9.0, and adding Bedrock token counting to its requirements raises the starting point to 1.2.0.